**Q: If Anthropic provides a tool on the Claude API, why would I still need to write code to run it?**

Some Anthropic-provided tools are client-side. For those, Anthropic supplies the definition: the tool's name, its schema, and the pattern in which Claude uses it. Execution stays with your harness, meaning the application code that receives Claude's tool calls and carries them out. Claude emits a call, and your program performs the action.

You don't have to begin from a blank file, because Anthropic provides reference implementations. The division of labor is that Anthropic decides what the tool looks like to Claude, while your application does the actual work. Bash, the text editor and memory are examples of tools in this category.